Jonas wants his research agent to lose its web-scraping tools once it reaches the writing phase. The scraper is a stdio MCP (Model Context Protocol) server configured at startup through the `mcpServers` option of the TypeScript Agent SDK. He calls `setMcpServers()` without it, but it keeps running and the result's `removed` list is empty.

Leaving a server out of the call disconnects only two kinds, outside a cloud session: servers that an earlier `setMcpServers()` call added, and in-process SDK servers. Claude Code lists those in `removed`. Every other server stays up and is absent from `removed`, including stdio, HTTP and SSE servers from the `mcpServers` option, servers from settings files, and servers that plugins provide. To make the scraper removable, Jonas should add it with `setMcpServers()` instead of the `mcpServers` option, then omit it from a later call.